**Q: When the Claude Code Migration Kit sorts my existing tests, how does it decide which ones come along, and what happens to the rest?**

In the categorize step of the 00b judge-setup prompt, Claude confirms the feasibility report's call #3 test census against the actual code, then puts every existing test in one of two classes. A **portable** test can be expressed as an external call that both implementations answer. An **internal-bound** test depends on functions, private state or language features that won't exist in the target language.

Internal-bound tests stay behind and are not used in the judge, the harness that compares old and new code. Claude notes what behavior they guarded so it isn't lost. The two counts are reported as a grep/file receipt, not a narrated total.